**I set `supports1m` on a model and now it's listed twice. Is that a bug? Also, the new one errors out.**

The second listing is expected. In Claude Desktop on third-party (3P), setting `supports1m: true` on an entry of `inferenceModels`, the picker's model list, adds a second picker entry whose name ends in **1M**, with **1M context window** beneath it:

```json
{
  "inferenceModels": [
    { "name": "my-gateway-alias", "supports1m": true }
  ]
}
```

As for the errors, check what your deployment accepts. Set `supports1m` only when the deployment accepts 1M-token requests for that model. If it doesn't, requests from the 1M entry fail at the provider, so remove the field from that entry.